**Step 4 and other Agent Sandbox applications**

Step 4 of the self-hosted Claude Managed Agents move to `v1beta1` on GKE is a patch loop that stores Agent Sandbox objects as `v1beta1`, and it covers the whole cluster. If other applications use Agent Sandbox on that cluster, migrate their objects first, and run the loop only after that.